# Self-Check: Four Situations in a Workflow Session

Each item concerns Claude Managed Agents (beta) with dynamic workflows on, where the agent can launch workflow runs: background programs that direct many agents. Decide on an answer before reading the one given.

**1. You sent `user.interrupt`, no run is open, and `session.status_idle` arrives with `end_turn`. Is the job complete?**

No conclusion is possible yet. Your interrupt caused that idle. The idle to count is one that comes after your next `user.message` or `user.define_outcome`.

**2. You defined an outcome, and the only open run is idle rather than running. Can an evaluation start?**

It cannot. An open run blocks evaluation in either state. The turn in which the agent reads the run's result can start one. That turn can also launch a new run, which is why you check for open runs again afterward.

**3. The agent's turn failed, the session went idle with `retries_exhausted`, and it has stayed idle. What now?**

Find the `session.error` that preceded the idle and fix whatever it points to. Then pick one of two routes: send a `user.message`, or read each run's `result` yourself.

**4. Your client has a branch for `agent.custom_tool_use` only. The agent also has an MCP tool that asks for confirmation. A colleague proposes adding a branch that approves everything. Is that adequate?**

A branch is needed, but not that one. Built-in and MCP tools request confirmation through `agent.tool_use` and `agent.mcp_tool_use` events whose `evaluated_permission` is `ask`, and the custom tool branch never sees them. Approving all of them would make `always_ask` behave like `always_allow`, so the new branch has to make a real decision for each call.